**Debugging a schema that never yields validated output**

Contradictory constraints make a schema unsatisfiable: no string can meet a `minLength` that exceeds its `maxLength`. In the Claude Agent SDK, a run against such a schema can complete and report `subtype: "success"` without any validated output. If this keeps happening, search the schema for conflicting constraints first. Should that search find nothing, strip the schema down until validation passes and add each constraint back individually. The symptom in code is an empty `structured_output`, which is `None` in Python and `undefined` in TypeScript.